Decisions about one area of the Model Context Protocol (MCP) project, for example an SDK, the documentation or a Working Group, are made independently by the people who look after that area. When a matter needs escalation, they take it to the Core Maintainers. These area stewards hold write access to their respective repositories, and MCP calls them Maintainers.